Six payables tools, two receivables tools and two spend tools add up to the ten that Claude gets when BILL is connected to it. A tool's group can be read from the start of its name, which is `payables_`, `receivables_` or `spend_`. Payables is the largest group in the BILL integration listed in the Claude marketplace, holding more than half of the tools.